The global propagator is the OpenTelemetry component that serializes trace context into request headers, and the `anthropic` SDK writes its `traceparent` header through the one your application has configured. The Claude API reads that header to parent its server-side span under the SDK's span. If the rest of your system is set up for a different format such as B3, add the W3C trace-context propagator as well, or the API can't read the header. Tracing in the SDK and the API is in beta.